`policy_attestations` in the response to a Claude API user profile update shows the zero data retention (ZDR) eligibility mark you just set. In Python, with `profile` returned by `client.beta.user_profiles.update`:

```python
print(profile.policy_attestations)
```

To read the mark later, retrieve the user profile with the same `platform-efs-attestation-2026-11-05` beta header. After marking, send the user profile's ID on every request made for that customer.